Instead of waiting for custom dashboards, 44,000 monthly users were able to query data directly through conversational analytics that reached 99.9% accuracy. Anthropic reported this result in its December 9, 2025 article on enterprise AI agents as evidence that the retail sector was seeing gains similar to those in other fields. The company behind the figures was L'Oréal.